A university department generates plugin names automatically from course titles, and some run well past a hundred characters with stray punctuation. The staff member maintaining the catalog needs to know which names Claude Desktop will take.

Claude Desktop accepts a marketplace or plugin name of at most 128 characters. The name may contain letters, digits, `.`, `_`, and `-`, and its first character must be a letter or digit. Claude Code's validator checks this when she runs `claude plugin validate .` in the marketplace directory. A name outside those limits produces one of two warnings:

```text
Marketplace name "<name>" is not accepted by Claude Desktop
Plugin name "<name>" is not accepted by Claude Desktop
```

She should rename each flagged item, shortening it to 128 characters or fewer and dropping any other punctuation.